Handler code in your own application is required for six of the tools that Anthropic provides on the Claude API: wait, browser use, computer use, text editor, bash and memory. These are the client tools, meaning Anthropic defines the schema and leaves execution to you. The remaining six are executed on Anthropic's infrastructure and are known as server tools: the MCP connector, tool search, advisor, code execution, web fetch and web search.